Dozens of hours of lead generation each week, manual searches through multiple systems ahead of client calls, and long specification documents that held back development cycles were the everyday problems of one growing SaaS company's sales, customer success, and product and engineering teams. Its business data sat siloed in HubSpot, Notion, Linear and internal databases, while engineering capacity was limited and product priorities competed. Anthropic's case study describes this as the situation at Chronograph, the private equity analytics platform, before it took up Claude Enterprise.